`BetaManagedAgentsBedrockSessionThreadAgent` is the resolved agent definition for a single session thread in Claude Managed Agents on Amazon Bedrock (beta). It is a snapshot of the agent taken at the time the thread is created, and its `version` field gives the agent version that the snapshot came from. The multiagent roster, meaning the list of agents a coordinator may spawn, is not repeated in this object. Read the roster from the session's `agent` instead.